Attribution for third-party software that may be contained in portions of Anthropic's skills for Claude is collected in a single document. Components appear there under the license that covers them, with a version number and a copyright line, and the wording of that license follows. This document is `THIRD_PARTY_NOTICES.md`, titled "Third-Party Notices", in the anthropics/skills repository on GitHub.